A request for a Plugin's versions can go out with no beta header, provided it carries `anthropic-version`:

```bash
curl https://api.anthropic.com/v1/organizations/plugins/$PLUGIN_ID/versions \
    -H 'anthropic-version: 2026-10-21' \
    -H "Authorization: Bearer $ANTHROPIC_API_KEY"
```

The header left out of this call is `anthropic-beta: ce-plugins-2026-09-01`. List Plugin Versions, part of the Claude Plugins API for Claude Enterprise organizations without HIPAA readiness enabled, takes that header when it is sent, and `anthropic-version` becomes mandatory when it is absent.